Peremptory challenges under 170.6, demurrers as against 12(b)(6) motions, and a different scope of discovery are three ways the California Code of Civil Procedure differs from the Federal Rules of Civil Procedure. A bar practice question on civil procedure can therefore have one answer under federal rules and another under state rules. These examples are the ones used by the `bar-prep-questions` skill, which Anthropic publishes in the Law Student plugin of its claude-for-legal GitHub repository.